Keep the signed checkpoints that you receive from your organization's Access Transparency log, because you cannot download an old one later. Historical checkpoints are never available through the Compliance API. A checkpoint you retained is the starting point for checking that the log still extends it, and the end point is in every case the most recently published checkpoint. The beta endpoint that links the two is the consistency proof, `GET /v1/compliance/transparency_log/consistency?from={size}`.